**Code that keeps its network access after a pause**

Suppose you pause an agent on self-hosted Claude Managed Agents and fear that code in its sandbox is still making network connections. This is possible, because a compromised sandbox's code can freeze the worker and continue. Two triggers tell you not to rely on the pause: you suspect a compromise, or a minute has passed and the session still reads `pausing`. With a terminal and an administrator's credential, set up as they are for pausing an agent, you then stop the sandbox by hand.